Enabling `caching` on the advisor tool, a beta Claude API tool through which an executor model consults a stronger advisor model, is a question of call count. With two or fewer advisor calls in a conversation, writing the cache costs more than the reads save. At roughly three calls it breaks even, and each further call improves the return. Long agent loops should have it on and short tasks should have it off. The choice needs to stay fixed for the whole conversation: toggling causes cache misses and edits `tools`, which can make the next request return a 400 error.